Context, output format, and constraints are the three things that make a prompt for Claude clear and direct. A developer on Claude Platform adds them so Claude can write a reply the app can use as is. Each of the three corresponds to a question that a new colleague would raise before starting the same task: what the work is for and who reads it, what the result should look like, and what it must stick to or leave out.